# The configured SSH program in Claude Desktop

In an SSH remote session, Claude Desktop connects to a host where Claude Code runs. Either the app's built-in SSH client or an OpenSSH client on the device carries the connection. Two settings matter here: `sshTransport` selects the client, with values such as `builtin`, `system-openssh` and `auto`, and `sshClientPath` names a specific `ssh` program.

When that program can't be used, the user sees the error card "Ask your IT team to fix the configured SSH program". Selecting **View details** on the card shows the program's path. Four causes lead to the card, and the platform narrows them down.

**The named program itself.** The program that `sshClientPath` names is missing, can't be run, or is too old.

**A Windows client that doesn't qualify.** On Windows, the named program can fall short of the conditions set for a Git for Windows client or for a client installed per user.

**No program named at all.** On macOS or Linux, the card also appears when `sshClientPath` isn't set, `sshTransport` is `system-openssh`, and the device can't start its own `ssh`.

**A blocked `ssh-keygen`.** On Windows or Linux, the card can appear even though the built-in client is in use. In that case the device is blocking the `ssh-keygen` that sits beside the program named by `sshClientPath`. The details include an `ssh-keygen:` line, and the fix is to allow the program on that line to run. The connection test words this last cause differently: "The SSH program your organization configured can't be used".

Earlier versions of Claude Desktop can phrase these messages differently.